`handler` is the function that a TypeScript listener exports in the email-agent demo of anthropics/claude-agent-sdk-demos. It is async and takes the email plus a `ListenerContext`, the object that exposes email operations and agent calls:

```typescript
// agent/custom_scripts/listeners/finance-email-labeler.ts
export async function handler(email: Email, context: ListenerContext) {
  // ...
}
```

The Finance Email Labeler example at that path reads fields including `email.messageId`, `email.from`, `email.subject` and `email.body`.